**Our team tracks prompt tests in a spreadsheet plus a few scripts, and it's getting messy. What does the Evaluate feature in the Anthropic Console offer a team like ours?**

Evaluate, which Anthropic announced on July 9, 2024, lets developers test a prompt against a range of real-world inputs directly in the Anthropic Console. It is offered as a replacement for your current arrangement: manually managing tests across spreadsheets or code. Anthropic says that testing on a spread of real-world inputs can help you build confidence in a prompt's quality before you deploy it to production.